Some runs of a seismology lab's Claude agent end with a handful of plots, and others end with a long series of them. The lab's Go service has to walk through all of them, and the developer was about to write page-fetching logic by hand.

The Anthropic Go SDK already handles paging. `client.Beta.Files.ListAutoPaging` (beta) returns an iterator that moves across pages automatically, here scoped to one Claude Managed Agents session, meaning one run of the agent.

```go
files := client.Beta.Files.ListAutoPaging(ctx, anthropic.BetaFileListParams{
    ScopeID: anthropic.String(session.ID),
    Betas:   []anthropic.AnthropicBeta{anthropic.AnthropicBetaManagedAgents2026_04_01},
})
for files.Next() {
    f := files.Current()
    fmt.Println(f.ID, f.Filename, f.Downloadable)
}
if err := files.Err(); err != nil {
    panic(err)
}
```

`Next` advances, and `Current` returns a file with `ID`, `Filename` and `Downloadable`. Once the loop ends, `files.Err()` must be checked.